**We compacted on demand early in a conversation, then started using async tools. Can we switch to threshold-based compaction from here?**

Not in that conversation. Compaction at a token threshold is a `context_management` edit and normally works with async tools, so it can shorten a Messages API conversation that has running or late results. The exception is your case: when `messages` contain a `compaction` block that compaction on demand returned, the API rejects compaction at a token threshold.

The `compaction` parameter is also blocked while running or late results are in `messages`. To use it again, turn the async calls into ordinary calls: end each running call, replace its first result with one final result, and remove its late results. Those edits invalidate the prompt cache from the first edited message on, and can fail the prefix check if responses have thinking blocks.